Key verification for customer-managed encryption keys (CMEK) runs differently in the two Claude products. Claude Platform makes it a step of its own: in the Claude Console's **Encryption keys** list, click **Verify** beside the Google Cloud KMS key. **Connected** means that the check passed, and **Connection failed** means that it didn't. Claude Enterprise runs the check after you click **Add**, and it can take up to 30 seconds.